**Adding another model's reply without losing Claude's reasoning**

A harness may let a model other than Claude answer some turns and then return to Claude Fable 5.1 on the Claude API. To keep the earlier reasoning valid, it places each outside reply at the end of the history as a plain assistant message, uses only `text` and `tool_use` content, includes no `thinking` blocks, and leaves prior content alone. Handled this way, older Claude thinking survives, and so does what Fable 5.1 thinks afterward. Preserved thinking does not treat such appended non-Claude turns as invalidating.